**Briefing: questions a team lead might ask about the GitHub plugin for Claude Code**

*What changes for developers who use it?*
They can handle GitHub tasks from inside Claude Code. With the GitHub plugin, repositories, issues, pull requests and workflows are all manageable without stepping out of the development environment.

*What does a developer have to do to start?*
The developer connects a GitHub account first. After that, interaction with repositories happens in natural language, through plain requests typed to Claude Code.

*Who deals with authentication and the GitHub API?*
The plugin does. According to its Claude marketplace listing, "The plugin handles authentication and API calls automatically." A developer states the request, and the plugin makes the calls that it requires.

*Does it help with security work?*
Security features are part of the plugin. The two examples that its listing gives are reviewing Dependabot alerts and examining the findings produced by code scanning. The listing describes both as ways of examining and reviewing results.

*How widely has it been installed?*
The install count shown for the GitHub plugin on its Claude marketplace page was 319,381.

*What is it built on?*
It is built on the official GitHub MCP server, which is the link between Claude Code and GitHub's platform. The listing presents it as being for repository management.